Leaving out the version and getting it wrong are handled differently by the Claude Platform Compliance API. A value that is empty or not an available version fails on all endpoints, with a 400 `invalid_request_error` like `anthropic-version: "2026-10" is not a valid version`. An absent header triggers `anthropic-version: header is required` on just some endpoints, the Security posture endpoint among them. One practice prevents both errors: put an available API version in the `anthropic-version` header of each request.